**Working with a very long PDF in Claude**

A 1200-page manual won't go into Claude as a single PDF, since the page limit for PDFs is 1000. Splitting a large document into smaller sections is the suggested way to stay within the limits. If you attempt the upload with a PDF over 1000 pages anyway, Claude rejects it and displays the message "Uploaded file is too large".